**Spans for newer and older Claude models alike**

A service still running on a 4-series model can get a span for each request if it uses `claude-haiku-4-5-20251001`, `claude-sonnet-4-6`, `claude-opus-4-5-20251101`, `claude-opus-4-6`, `claude-opus-4-7` or `claude-opus-4-8`. The same holds for `claude-haiku-5-5`, for `claude-sonnet-5`, `claude-sonnet-5-5` and `claude-sonnet-5-6`, for `claude-opus-5`, `claude-opus-5-5` and `claude-opus-5-6`, for `claude-fable-5`, `claude-fable-5-1` and `claude-fable-5-2`, and for `claude-mythos-preview`, `claude-mythos-5`, `claude-mythos-5-1` and `claude-mythos-5-2`. Together these make up the supported models for OpenTelemetry tracing with the Anthropic SDK.